**Q: A colleague told me the Typefully integration for Claude has dedicated tools for comments and threads, including deletion. Is that accurate?**

Your colleague is right. Of the 24 tools shown in the Typefully listing on Claude's marketplace, six are comment and thread tools. Three are named for comments alone: `create_comment`, `list_comments`, and `delete_comment`. The other three have "thread" in their names: `comments_add_comment_to_thread`, `comments_resolve_thread`, and `delete_thread`. Two of the six, `delete_comment` and `delete_thread`, are deletion tools. Typefully is a social media scheduler, and its listing says that a user can ask Claude to add, reply to, and resolve comments on drafts when collaborating with a team.